Skills in the `employment-legal` plugin of Claude for Legal, which are the workflows a user invokes such as hiring review or termination review, report when one of their outputs used a default that the user should tune. The practice profile, the plugin's stored configuration file, can then be changed in three ways. The user can re-run setup, edit the file directly, or tell a skill to record a new position.